A transcript from a Claude Managed Agents (beta) session stays stored until the developer deletes it, since each session is a resource that keeps state. The feature's data retention status fits that design: it is marked not eligible for ZDR, short for zero data retention. The sole case carved out from this ineligibility is Managed Agents run self-hosted under Legacy ZDR.